`OptimizedRenderer` is the example class that the partner-built Zoom plugin (Anthropic's knowledge-work-plugins repository) uses to show buffer pre-allocation for Zoom Video SDK raw data on Windows. It implements `IZoomVideoSDKRawDataPipeDelegate`, which receives frames, and stores an RGB buffer with its width and height. In `onRawDataFrameReceived` it reallocates only when the stream size differs from the stored size.

```cpp
class OptimizedRenderer : public IZoomVideoSDKRawDataPipeDelegate {
    unsigned char* rgbBuffer = nullptr;
    int bufferWidth = 0;
    int bufferHeight = 0;
    
    void onRawDataFrameReceived(YUVRawDataI420* data) override {
        int w = data->GetStreamWidth();
        int h = data->GetStreamHeight();
        
        // Reallocate only if resolution changed
        if (w != bufferWidth || h != bufferHeight) {
            delete[] rgbBuffer;
            rgbBuffer = new unsigned char[w * h * 3];
            bufferWidth = w;
            bufferHeight = h;
        }
        
        // Convert and render
        ConvertYUV420ToRGB(..., rgbBuffer);
        RenderToWindow(rgbBuffer, w, h);
    }
};
```